**Q: Some user messages on my TypeScript Agent SDK stream have an `isReplay` flag. What shape do those have, and can I count on them having an ID?**

Those are `SDKUserMessageReplay` messages, which are replayed user messages. They have `type: "user"` like an ordinary `SDKUserMessage`, and they are marked with `isReplay: true`. You can rely on the IDs: `uuid` and `session_id` are both required on a replay, whereas both are optional on `SDKUserMessage`.

```typescript
type SDKUserMessageReplay = {
  type: "user";
  uuid: UUID;
  session_id: string;
  message: MessageParam;
  parent_tool_use_id: string | null;
  isSynthetic?: boolean;
  client_composed?: true;
  tool_use_result?: unknown;
  origin?: SDKMessageOrigin;
  isReplay: true;
};
```

The content is in `message`, a `MessageParam`. `parent_tool_use_id` is always there but may be `null`. The four fields `isSynthetic`, `client_composed`, `tool_use_result` and `origin` are optional, so check for them before reading.